**Editing a prompt and picking suggestions with the mouse**

To fix a word in the middle of a long prompt, you can click at that point and the cursor moves there. To take a command offered after typing `/`, or a file offered after `@`, point at its row, which is highlighted as you hover, and click it to accept. Both gestures come from fullscreen rendering in the Claude Code CLI, a research preview renderer that handles mouse events inside the app.